**I'd love to set up a recurring present for my sister through Claude. Can Shopping by Supraise do that, and would it start straight away?**

Shopping by Supraise can set that up, but it will not start until you switch it on. The plugin lets you arrange gifts either once or on repeat, and the recipient can be you, someone you know or a stranger. A repeating gift for your sister fits the "someone you know" case. Any gift plan created in Claude stays paused until you turn it on at supraise.com, so after creating the plan in the chat you need to visit that site to activate it. Gift plans also require a Supraise account.